**Q: Suppose someone copies a managed identity token off our Azure VM. Is waiting for it to expire good enough on the Anthropic side?**

Waiting leaves the token usable. When a Microsoft Entra token used for Anthropic Workload Identity Federation leaks, disable the federation rule, the record that decides which tokens can be exchanged for Claude API access tokens.

The wait could be long. Managed identities require the federation issuer to accept lifetimes of `86400` seconds through `max_jwt_lifetime_seconds`, and a longer accepted lifetime keeps a leaked token exchangeable for longer. Ahead of any incident, write the rule with a tight match on the `oid` claim (the managed identity's object ID), which restricts the identities whose tokens can be exchanged at all.